**Do I have to build my own browser or desktop driver for Claude's SDK toolsets, or does someone ship one?**

Four partners ship one. A driver is the code that operates the browser or desktop, and the beta toolset classes in the Anthropic Python and TypeScript SDKs pass Claude's calls to it. Match the partner to the toolset you need:

- **Browser Use:** a driver for the browser toolset.
- **Browserbase:** its Stagehand driver, also for the browser toolset.
- **Daytona:** a driver for the computer toolset, which works through desktop screenshots, mouse and keyboard.
- **E2B:** drivers for both toolsets.

An agent that only works in webpages can use Browser Use, Browserbase or E2B. For a desktop agent, look at Daytona or E2B.